**Which value wins when Claude Code has generic and specific OTLP settings**

For endpoints and protocols, the more specific setting wins in Claude Code's OpenTelemetry export: a value for one signal replaces the generic value for that signal. Logs can therefore use `http/protobuf` while the general protocol is `grpc`:

```bash
export OTEL_EXPORTER_OTLP_PROTOCOL=grpc
export OTEL_EXPORTER_OTLP_LOGS_PROTOCOL=http/protobuf
```

The overriding settings are the per-signal variables, such as `OTEL_EXPORTER_OTLP_LOGS_PROTOCOL` and `OTEL_EXPORTER_OTLP_METRICS_ENDPOINT`. A developer's override isn't guaranteed to last where an administrator uses managed settings, since v2.1.217 and later strip conflicting ones at startup.